The usage dashboard at a language-tutoring startup shows input tokens dropping sharply overnight, though traffic is unchanged. The operations lead wonders whether requests are being truncated. The day before, a developer added `cache_control` to the agent's tool list.

That field turned on prompt caching in the Claude Messages API, which stores the prefix of a request up to a cache point. With caching on, `input_tokens` leaves out the cached prefix. A dashboard that plots only that number undercounts what each request carries.

A request's true input total is three counts added together: `input_tokens` + `cache_read_input_tokens` + `cache_creation_input_tokens`. The dashboard should sum all three for size. For cost, the parts are priced differently: on Claude Sonnet 5, reading the prefix costs a tenth of the normal input price, and writing the default five-minute cache costs 1.25 times that price.